**Q: Our client runs a Google Cloud Storage bucket for EFS and keeps asking where inside it they should be working. What do I tell them?**

Point them to the customer's own folders. With a customer-held Google Cloud Storage bucket under Enterprise Frontier Safeguards (EFS) on Claude Platform, those folders serve two purposes.

During verification, you send test requests with their user profile ID through the linked workspace, and they look in their own folders for the new objects, which can take time to appear. Later, when a Safety Case needs an answer, they reply with a response file in those same folders. Anthropic doesn't notify them of a Safety Case and you can't respond for them, so they also need alerts for new files.